**Second cluster joining an existing MCP tunnel (Claude Enterprise, Helm). I want to be able to swap out the certificate authority later. What do I do now?**

Use your own certificate authority (CA) and share it between the clusters. That is the recommended practice when one tunnel is served from several clusters.

The reason is arithmetic. Two CAs is the most that a tunnel can hold, and every install deployed with a setup token adds one. If both clusters take that route, the tunnel is full, with no room left for a CA replacement. A single shared CA occupies one slot and leaves the other open.

Sharing calls for care at removal time. Revoking a CA makes requests fail immediately on any install still using it, until an Owner adds it again or you replace it, so leave it in place while either cluster depends on it.